After a todo is created in a Claude Agent SDK session, the application receives an object shaped `{ task: { id, subject, description? } }`, where `description` may be absent. This is the `tool_use_result` value for the `TaskCreate` tool, and it is where the assigned task ID can be read. Python programs get it as a plain dict with those keys. For TypeScript, the object is documented among the tool output types as `TaskCreateOutput`.

```typescript
const out = message.tool_use_result as { task?: { id: string } };
if (out?.task?.id) console.log(out.task.id);
```